An administrator looking for a configuration key to relocate the home-directory data that the two Claude Desktop modes have in common won't find one. Because these locations are in the home directory, they are separate for each OS user account, but within one account Claude Desktop on third-party (3P) and standard Claude Desktop both use them. That remains true with the migration to Claude Enterprise on, when the standard mode additionally copies the migrated data. The three locations are `~/Claude/`, `~/.claude/`, and `~/.claude.json`.